Turning on **Chat and Cowork unified** for Claude Science (beta) in a HIPAA organization gives it to all members with a User, Admin or Owner role. Excluding someone takes preparation: assign them a custom role holding the features they need, switch their role to **Custom**, and confirm that **Chat and Cowork unified** is in none of their custom roles. At the moment of enabling it, uncheck the custom roles that should go without, and verify that the remaining ones have **Chat** and **Code execution and file creation**. Any edit to a role affects all of its holders.